**One entry instead of a long list**

During a game jam, a developer wants an assistant that can run build commands, change level files and look things up online. He starts typing a separate declaration for each ability and wonders which ones he has to switch on.

With Claude Managed Agents (beta), a single entry does it. Adding `agent_toolset_20260401` to the `tools` array at agent creation enables the full built-in toolset, and every tool in it is on by default. In the Python SDK:

```python
agent = client.beta.agents.create(
    name="Game Jam Helper",
    model="claude-opus-5-6",
    tools=[{"type": "agent_toolset_20260401"}],
)
```

The resulting agent has `bash`, `read`, `write`, `edit`, `glob`, `grep`, `web_fetch` and `web_search`. No per-tool switches are needed unless he later wants to disable a tool or override its settings, which the entry's `configs` array handles.